Can you say for certain that, since the backup, nobody paused an agent and no sandbox was force-stopped? Ask this before restoring the database of a self-hosted Claude Managed Agents deployment. Pauses that came later than the backup are lifted by the restore, including those that risk detection made. If the answer is no or unknown, start with the procedure named "Keep a pause through a database restore". It returns you to the regular restore steps when they're needed.